To get rid of a directly created Claude Enterprise group that is no longer needed, use an Enterprise Admin API key with `write:rbac_groups`. A successful deletion is confirmed by a small body naming the group:

```json
{
  "id": "rbac_group_01UvWxYzAbCdEfGhIjKlMn",
  "type": "rbac_group_deleted"
}
```

That response comes from the Admin API request `DELETE /v1/organizations/rbac_groups/{rbac_group_id}`. Python SDK users send it with `client.beta.organization.rbac_groups.delete("rbac_group_01UvWxYzAbCdEfGhIjKlMn")`, where `client` is `anthropic.Anthropic()`.